"This library already does the hash tree, so we're covered," says a developer at a furniture-rental company, adding one dependency to a script that checks Anthropic's access events for tampering. The script feeds it JSON from the language's default serializer.

Two standards are involved in the Access Transparency transparency log, the signed, append-only event record that eligible customers read in beta through the Compliance API. Each event becomes a leaf, and leaves use the JSON Canonicalization Scheme from RFC 8785 (https://www.rfc-editor.org/rfc/rfc8785). The Merkle tree, inclusion proofs, and consistency proofs come from RFC 9162 (https://www.rfc-editor.org/rfc/rfc9162). The script needs an implementation of each.

Canonical JSON is not the whole leaf, either. The first byte of a leaf entry is its leaf version, which says which fields the leaf commits to, and one log can hold several versions. Anthropic's open-source `axt-verify` rebuilds leaves, provided the release supports the newest version the log writes.